**Q: Our organization uses the HIPAA-ready configuration. Can we still bring our work over from standalone Claude Design (claude.ai/design) to Claude?**

Yes. Projects can move once an owner turns on both Artifacts and Design in Organization settings > Artifacts. Each project arrives private to its owner. Design systems follow a stricter rule: they move only when an owner also turns on Design systems and uses "Move everything," the option that moves the whole organization's work at once. These rules replace the usual ones about sharing and about who can move design systems.

Moved projects, moved design systems, and standalone Claude Design itself aren't covered under your business associate agreement (BAA), so keep protected health information (PHI) out of them. The standalone site closes on December 14, 2026.